Citations in the Claude API are limited to text: images can't be cited. For PDF documents, the API extracts the text and chunks it into sentences, and those sentences are what citations draw on. A PDF that is a scan of a document and has no extractable text therefore can't be cited. All active models support citations, `claude-opus-5-6` among them, and the PDF document type is intended for files with text content.